A restaurant point-of-sale vendor already has Claude labeling tickets by what the customer wants, and the labels are right. Complaints continue anyway. A chain whose registers froze during dinner service waits behind a café reporting a cosmetic glitch, because both are tagged as technical issues. A message in Spanish lands with an agent who does not speak it.

Intent is only one input to ticket routing with Claude. Other factors might also influence routing and prioritization, such as urgency, customer type, SLAs (service level agreements) and language, and an automated system should take such criteria into account. The vendor's developer should learn how the support team weighs these factors today and build them into the routing alongside intent. The frozen registers raise urgency and customer type, and the Spanish message raises language.